**Q: Is Niteshift's automation limited to bug fixes?**

No. Bug fixes are one of three kinds of routine work that Niteshift, a cloud agent platform powered by Claude, names for automation. The other two are feature requests and performance optimizations. Niteshift groups them under the heading "Automate Routine Work" in its Claude Marketplace listing. According to the company, a team sets up the automations once, and they then remove routine work from the engineering backlog. A team could therefore use them for incoming feature requests or performance work as well as for defects.